**Q: I've used the Messages endpoint for a while. When I'm caching a large document and asking a question about it in one message, how should I lay out the content?**

Use two text blocks. The Claude Cookbook prompt caching tutorial (August 14, 2024, Python SDK, `claude-sonnet-4-5`) puts the large document first with `cache_control`, the parameter that enables caching, and then places the question in a second block without it:

```python
MODEL_NAME = "claude-sonnet-4-5"

messages = [
    {
        "role": "user",
        "content": [
            {
                "type": "text",
                "text": "<book>" + book_content + "</book>",
                "cache_control": {"type": "ephemeral"},
            },
            {"type": "text", "text": "What is the title of this book? Only output the title."},
        ],
    }
]

response = client.messages.create(model=MODEL_NAME, max_tokens=300, messages=messages)
```

In this code, `client` is `anthropic.Anthropic()` and `book_content` is the document string. Both blocks sit in the same user message.